The **Submit for review** dialog box opens when you click the button of that name on a Sign in with Claude OAuth app's page (beta) in the Claude Console. It may display up to three items: **Prove your domain**, **Include your connectors** (for submitting connectors along with the app's review), and a checkbox to accept terms. After handling whichever ones appear, click **Submit for review** again inside the dialog box. Approval lets any Claude user sign in.